Reading paragraphs about every risky deal eats up a pipeline meeting, and typing the narrative on Sunday night eats up a rep's time. A prompt to Claude Cowork can address both. Capping the length of each item produces an at-risk list that is quick to scan, and the wording for that is "say why in one line each." Getting the story around the scores written as well comes from requesting a "manager-ready review doc."